Scheduling a review with five colleagues costs a management consultant several rounds of "does Tuesday work?" emails. Then, ten minutes before each client call, she hunts through her inbox for the latest threads and files.

Claude for Outlook covers the calendar as well as mail, on Pro, Max, Team, and Enterprise plans. She can ask it to find meeting times across attendees, and it drafts the invite into Outlook's native appointment form, the usual form for a calendar entry. Before her next meeting, she can ask for prep and get a one-page brief of recent threads and attached documents.

Free/busy lookups go beyond the open email, so they need a one-time approval to read her mailbox. In some organizations only an administrator can give that approval.